"Your table is ready" messages for a restaurant waitlist are one sentence long, and the Ruby developer behind them wants Claude Sonnet 5.6 to skip its reasoning. Switching it off produces a 400 error. Lowering the effort setting and trying again produces another, and so does granting a tiny token allowance for reasoning.

All three attempts fail for one reason: thinking is always on for Claude Sonnet 5.6, Claude Opus 5.6 and Claude Opus 5.5. On these models the Claude API rejects `thinking: { type: "disabled" }` with a 400 at every effort level, and it rejects a thinking budget (`budget_tokens`) too.

A valid request from the Anthropic Ruby SDK either leaves `thinking` out or sends `thinking: { type: "adaptive" }`; the two are equivalent. The control for how deeply these models think is `output_config.effort`, which defaults to `medium` on all three.